Marta runs IT for a logistics firm that deploys Claude Desktop on third-party (3P), and management wants Claude to stop searching the internet and opening web pages altogether. The app has two built-in web tools: Web Search, which runs a search-engine query and returns ranked results, and Web Fetch, which retrieves the contents of a specific URL. She removes both by listing them in the `disabledBuiltinTools` configuration key:

```json
["WebSearch", "WebFetch"]
```

One exception matters for her rollout. If the organization routes Web Fetch through its own MCP server, the `"WebFetch"` entry doesn't remove Web Fetch, and the tool keeps working despite being in the list. Marta checks whether her configuration uses that routing before she tells management that page fetching is gone.